The trust domain of Model Context Protocol (MCP) servers is cumulative. Every server you configure shares the same model context, which means a single malicious server can influence how the agent uses the tools of every other server. Each new install extends the surface that all of the other configured servers are exposed to, so adding a server is a decision that affects the whole set.